**Why tokens can go faster during Claude research sessions**

Running several searches and then analyzing the results comprehensively can use up tokens at a quicker rate. This is how Claude's Research mode works, so subscribers on paid plans (Pro, Max, Ultra) may see faster consumption with it. Research draws on the plan's included usage first. After the included limits are exceeded, further Research activity is covered by usage credits, the pay-as-you-go option billed at standard API pricing, if the subscriber has turned them on.